A landscaper notices something odd about how her nursery bills are checked. A shrub line billed a few dollars above the ordered price raises no price flag, yet a bill for one more tree than was delivered is flagged. She asks whether this is inconsistent.

It is deliberate. The ap-processor skill in Anthropic's small-business plugin uses asymmetric default tolerances when an owner has no policy of their own. Quantity gets no room: any overage at all is flagged. Price gets some room: a line is flagged only above 2% or USD 25, whichever is larger.

The skill gives its reasoning in one sentence: "Being billed for more units than arrived is theft or error every time; a small price move is often just a market." By that logic the extra tree always needs explaining, while a slightly higher shrub price often does not.